A game studio runs its agents' sandbox on its own machines, with a worker process that polls for jobs and reports progress. To get started, someone gave that worker full access, and the team now wants to trim it. Claude Platform on AWS has a managed IAM policy for this case: `AnthropicSelfHostedEnvironmentAccess`, the narrowest managed policy sufficient to run a self-hosted sandbox worker.

The policy goes on the principal that the environment worker authenticates as. It grants six actions: `GetEnvironment`, `ProcessEnvironmentWork`, `GetSession`, `UpdateSession`, `GetSkill`, and `CallWithBearerToken`. `ProcessEnvironmentWork` authorizes the worker's loop, including `GET /v1/environments/{id}/work/poll` and the `ack`, `heartbeat`, and `stop` routes for a work item. `CallWithBearerToken` lets the worker authenticate with an API key.